**Q: Our channel inventory from the Claude Tag API is missing entries, with no errors logged. The exporter quits once it receives fewer items than it asked for, which I understood to be the standard end signal. What's wrong?**

That end signal doesn't hold here. In the Claude Tag API (beta, Claude Enterprise organizations only), a page of channels can contain fewer channels than `limit`, or none at all, and still include a cursor that leads to more. Your exporter is treating such a page as the last one and skipping whatever follows.

Ignore the item count and test the cursor, which is `next_page` in the JSON. While it has a value, pass it unchanged as `page` on the next request. The list is finished only when a response has no cursor, shown as `"next_page": null`.